Keep-tail compaction is a beta feature of the Claude Messages API, offered on select models, that summarizes older turns and keeps recent turns verbatim after the summary block. It requires the beta header `compact-2026-09-04`. In the Python SDK, the compaction request passes that value in `betas` and sends only the older messages, held here in `older`:

```python
import anthropic

client = anthropic.Anthropic()
summary = client.beta.messages.create(
    model="claude-opus-5-6",
    max_tokens=16000,
    betas=["compact-2026-09-04"],
    messages=older,
    compaction={"type": "summarize"},
)
```